A planner who handles trusts and tax questions for several families is wary of AI-generated numbers. Before she repeats a figure to a client, she wants to see the document it came from.

Wealth.com spoke to this concern in Anthropic's September 14, 2026 announcement of Claude for Financial Advisors, a suite of connectors and workflow skills. It said that estate and tax are the layers of a client's plan that have to be exact, and described itself as the system of record for the estate and tax positions clients actually have. According to Wealth.com, inside Claude "that record can answer questions directly, with every figure tracing back to the source document that produced it."

The Wealth.com connector gives Claude a structured view that includes trust and will summaries, tax return insights and the full balance sheet. The planner can choose to connect Wealth.com during the advisor plugin's guided setup.